**Q: Who sees Claude Tag's answers in a private channel?**

Only that channel's members. When Claude Tag replies in a private channel, the reply is visible to the people in that channel and not to people outside it, because the channel's boundary applies to Claude just as it does to people. Members-only still means shared within the group: anyone in the channel can correct or continue a thread with Claude. When you run a sensitive task there, a good check is that the reply is visible only in that channel and uses only what that channel holds.